**`BrowserFindConfig` and related config objects in the Claude Messages API**

`BrowserFindConfig`, `BrowserFormInputConfig`, `BrowserGetPageTextConfig` and `BrowserHoldKeyConfig` are among the config override objects that the Claude Messages API defines for browser actions. Each belongs to one action. `BrowserFindConfig` holds the config overrides for `find`, `BrowserFormInputConfig` those for `form_input`, `BrowserGetPageTextConfig` those for `get_page_text`, and `BrowserHoldKeyConfig` those for `hold_key`, the action that holds a key or key chord down for a duration and then releases it.